Daniel, a retired teacher organizing a family reunion, wants Claude to read the relatives' replies in his Google inbox. He has never linked an account to Claude and isn't sure how he would know that it worked.

He needs the Gmail connector, which takes three steps to set up:

1. Go to the Connectors directory at claude.ai/customize/connectors.
2. Find **Gmail**, select it to open its page, and select **Connect**, **Connect to Claude**, or **Add**, whichever the page shows.
3. Sign in to the Google account and grant the requested permissions.

To confirm, Daniel checks his connector list at claude.ai/customize/connectors/yours once he is back in Claude. Gmail appears there with no **Connect** button. Someone on a Team or Enterprise plan would first need an Owner or Primary Owner to enable Gmail for the organization.